`/claude-api hillclimb` needs a runnable eval, because it works by testing Claude prompt wordings against the project's own quality check. With nothing to run, it has nothing to test the wordings against. A project in that position deals with the missing eval first, and `/claude-api build-eval` is the subcommand that helps create one. The `latency-optimize` subcommand follows this order, offering `build-eval` ahead of `hillclimb` when no runnable eval exists.